Fresh coding context is the stated goal of a code search offered through the Claude marketplace on claude.com. To supply it, the search covers three kinds of places: GitHub repos, docs sites and StackOverflow, with the listing putting the scale at "billions of GitHub repos, docs sites, and StackOverflow." The same listing claims that the best code examples and documentation are what it finds. This description belongs to Exa MCP, the Exa connector for Claude.